**New to Claude Duet. Tasks and channels are different things, right?**

Yes, they serve different purposes. In Claude Duet, Anthropic's proactive agent for work, channels are where you talk about the work with Claude. The Tasks tab is a shared to-do list between you and Claude. It keeps all of Claude Duet's active, saved, and past tasks in one place, so you can see what's in progress and steer the work. To check what Claude Duet is working on, open Tasks, and to discuss it, use a channel.